Retiring a recurring agent job for good in Claude Managed Agents (beta) ends its cron schedule and leaves the scheduled deployment closed to any later edit. No step reverses this. A team that may want an hourly monitor back next month should pause the deployment, which can be undone. A team that is finished with it uses the terminal operation, `client.beta.deployments.archive(id)`. Both choices in the Python SDK:

```python
client.beta.deployments.pause(deployment.id)    # reversible
client.beta.deployments.archive(deployment.id)  # terminal
```